A middle school science teacher gets an email saying her district has finished setting up an AI service for staff. She has never used it and wants to know what she actually receives, and whether the other staff at her school are included too.

Once a school or district is set up on Claude for Teachers, its educators and school staff get free access. That access covers Claude capabilities built for K-12 educators. Among them are teaching skills, state standards together with the high-quality curricula beneath them, and connections to the K-12 tools teachers already use. Anthropic extends the access to school staff as well as educators, so her colleagues outside the classroom are part of it. The access follows from an administrator having verified the organization, accepted the terms, and connected its email domain and single sign-on.